An HR coordinator watches her browser agent open a "Department" list on an onboarding form. She can see the choices on her monitor, yet the agent stalls as though the list weren't there.

The list may be missing from the screenshot. Anthropic's guide "Best practices for computer and browser use with Claude" (May 13, 2026, covering Opus 4.6, Sonnet 4.6, Haiku 4.5 and Opus 4.7) notes that some failures aren't about click accuracy. Certain dropdown menus may invoke system-level UI that the browser viewport doesn't capture. The model appears to be failing the task, but it cannot see the menu that it needs to interact with.

In cases like these, the guide says the model should rely on methods other than clicking: JavaScript execution, keyboard navigation, or direct manipulation of the document object model (DOM).